A freelance developer built a client dashboard that asks Zoom for the same meeting details each time someone refreshes the page. Every refresh spends another request from the account's quota.

The rate-limiting guide in the partner-built Zoom plugin for Claude recommends caching Zoom API GET responses, and gives this example:

```javascript
const cache = new Map();

async function cachedGet(path, ttlMs = 60000) {
  const cached = cache.get(path);
  if (cached && Date.now() - cached.time < ttlMs) {
    return cached.data;
  }
  const data = await zoom.request('GET', path);
  cache.set(path, { data, time: Date.now() });
  return data;
}
```

Each response is stored with a timestamp in a `Map` keyed by the request path. The `ttlMs` parameter is the time to live (TTL), 60000 ms or 60 seconds by default. While an entry is younger than the TTL, `cachedGet` returns it without calling Zoom. Otherwise it makes the request and stores the fresh result.